If the API rejects images as too large and names the ones it rejected, the remaining images in a Claude Code conversation are left in place and just the named ones are taken out. The removal carries forward, so those images do not return on subsequent turns. This improved recovery shipped in Claude Code version 2.1.333.